**When a month's per-user cost stops changing**

October 1 spend can still move until about November 7, and so can spend from the rest of October, because the cutoff is tied to the calendar month and falls roughly 7 days after that month ends. Two things cause the changes: events that arrive late and reconciliation runs. A figure saved earlier may therefore differ from a later query of the same dates. This revision period applies to the legacy Claude Enterprise Get Per-User Cost endpoint, `GET /v1/organizations/analytics/user_cost_report`.